**How to Set Up the CMS Coverage Connector for Claude**

The CMS Coverage connector lets Claude search Medicare Part B coverage policies in the Medicare Coverage Database run by the Centers for Medicare & Medicaid Services (CMS). It depends on Claude's support for remote connectors. There are three setup paths, and the right one depends on who you are and where you use Claude.

Before you start, note that the server may return data under third-party license agreements, and connecting to it means agreeing to follow any that apply.

**Path 1: Organization Owner on a Team or Enterprise plan**

1. Open Admin settings > Connectors.
2. Click "Browse connectors".
3. Click "CMS Coverage".
4. Click "Add to your team".

**Path 2: Individual Claude user**

1. Open Settings > Connectors.
2. Find "CMS Coverage".
3. Click "Connect".

**Path 3: Claude Code user**

In Claude Code the integration is installed as a plugin from the `anthropics/healthcare` marketplace. Add the marketplace first:

```
/plugin marketplace add anthropics/healthcare
```

Then install the plugin:

```
/plugin install cms-coverage@healthcare
```

Restart Claude Code, and confirm that the server is connected:

```
/mcp
```

**Telling the paths apart**

The two app paths start in different menus and end on different buttons. An Owner works in Admin settings and finishes with "Add to your team", whereas an individual works in Settings and finishes with "Connect". The Claude Code path uses slash commands and has a restart between installing and verifying.